The body of a 404 from the Compliance API's Security posture endpoint is identical whatever the cause, and a path that does not exist returns that same body. It therefore cannot tell a mistyped URL from a deleted organization or a Security posture page that was turned off. A client should not retry a 404 `not_found_error` at once, and should not take it to mean that the organization has no failed controls.